An HTTP redirect from a session's MCP proxy is not followed by MCP requests in cloud or self-hosted runner sessions. Redirects are likewise not followed on requests sent to Anthropic-hosted MCP servers or to the connector proxy of claude.ai. One case stayed as it was: a redirect issued by a connector's own server. Both changes shipped in version 2.1.299 of Claude Code, Anthropic's agentic coding tool.